Someone new to Claude Managed Agents (beta) needs both a mental model and working code. The mental model is Agent configs versus Sessions, together with the mandatory Agent (once) → Session (every run) flow. The working pieces are a templated agent config, environments and tools, a session loop, and code that runs in the developer's language. One interview in Claude Code delivers all of these, started through the `claude-api` skill:

```text
/claude-api managed-agents-onboard
```